`RIVET_CHATBOT_PORT` and `RIVET_TEAMCHAT_PORT` are the environment variables that set the listening ports in the Zoom Rivet multi-client example, part of the Zoom plugin in Anthropic's knowledge-work-plugins repository. The first belongs to `ChatbotClient` and falls back to 4001 when unset. The second belongs to `TeamChatClient` and falls back to 4002. Each value is converted with `Number` and later passed to its client's constructor as the `port` option.

```javascript
const CHATBOT_PORT = Number(process.env.RIVET_CHATBOT_PORT || 4001);
const TEAMCHAT_PORT = Number(process.env.RIVET_TEAMCHAT_PORT || 4002);
```